**Installing Mesa packages for a Zoom Linux app**

Two Mesa packages on Ubuntu, or three on CentOS, make up the fix that the Zoom plugin's Meeting SDK reference gives for a libGL loading failure. The Ubuntu command is `apt-get install mesa-libGL mesa-dri-drivers`. The CentOS command is `yum install mesa-libGL mesa-libGL-devel mesa-dri-drivers`. Either one answers this message from an app built on the Zoom Meeting SDK for Linux:

```
libGL error: MESA-LOADER: failed to open swrast
```